Ten skills, by the count in its Claude marketplace listing, make up one plugin for Wix Stores merchants. Their subjects include email marketing, embedded signup forms, and popups of the spin-to-win and exit-intent kinds. Coupon profitability, checkout drop-off, product pages and mobile CRO, short for conversion rate optimization, are covered as well. The plugin bundling this set is WiX Stores Sales & CRO - Automations.app.